The Claude Code ROI guide in Anthropic's claude-code-monitoring-guide repository defines `problemPatterns`, pseudocode for finding where developers get stuck with Claude Code. It detects three things: sessions longer than 30 minutes with no commits, more than 10 rejected code edit decisions per developer and tool, and API errors counted by error and model.

```
problemPatterns = {
  // Long sessions with no commits
  longUnproductiveSessions = filter(
    duration > 30min AND claude_code.commit.count == 0,
    group by (developerId, sessionId)
  ),
  // High rejection rates
  toolRejectionHotspots = filter(
    claude_code.code_edit_tool.decision{decision="reject"} > 10,
    group by (developerId, tool)
  ),
  // API errors
  apiErrorPatterns = group by (error, model) {
    count(claude_code.api_error)
  }
}
```